**Style guide: writing the text report for a run that included a breadth pass**

A `/claude-api hillclimb` run, which tunes a Claude-powered app round by round against a fixed eval, closes with a short text report. These conventions cover where it goes, what stays out of it, and how to describe one unusual kind of round.

**Put it where the user will read it.** The pull request description is its home when a PR is wanted. In every other case it is a markdown file.

**Keep it a companion.** The report accompanies `report.html`, the generated artifact for per-case detail, and cannot stand in for it.

**Point, don't paste.** Avoid copying transcripts or case-by-case results inline. A sentence such as "Transcripts for each case are in `report.html`" suits the full viewer. With the lite version, refer to trace files, since that is what it offers.

**Explain a bundled round when a reader might question it.** A breadth pass drafts minimal coverage for every uncovered dimension in parallel and applies it all at once, which departs on purpose from one change per round. A reader of the per-round table may ask which addition produced the gain. Sample wording:

> Round 7 was a breadth pass over twelve uncovered topics. The topics are independent, so they were added together. The round tested coverage and not attribution, and no single topic would have moved the score enough to measure by itself.

Those three points (independence, coverage as the question, and effects too small to measure singly) are the justification for bundling the changes.